With an API key in `$ANTHROPIC_API_KEY` and a destination ID in `$DESTINATION_ID`, one shell command permanently removes a telemetry destination on the Claude API:

```bash
curl https://api.anthropic.com/v1/organizations/telemetry_destinations/$DESTINATION_ID \
    -X DELETE \
    -H 'anthropic-version: 2026-10-21' \
    -H "Authorization: Bearer $ANTHROPIC_API_KEY"
```

The key travels as a Bearer token, and the version header carries `2026-10-21`. The endpoint that this curl request reaches is Delete a Telemetry Destination.